**Q: Which Claude model did Anthropic tie the analysis tool to, and what did it claim about accuracy?**

The model named was Claude 3.5 Sonnet. In its October 2024 launch post for the Claude.ai analysis tool, a feature that let Claude write and run JavaScript code, Anthropic said that being able to process information and run code meant users got more accurate answers. It presented this gain as building on Claude 3.5 Sonnet's coding and data skills, which it called "state-of-the-art." Both the accuracy claim and that description of Claude 3.5 Sonnet are Anthropic's own statements, made as of October 24, 2024.